**Q: What's allowed in the tracker-safe comment from a product-legal launch review?**

Four things only. The launch-review skill in Anthropic's claude-for-legal repository limits the redacted comment to the launch status (green, yellow or red), the conditions written as bulleted instructions to the PM or engineering, a deadline per condition and an owner per condition. One condition from the skill's example reads:

```markdown
- [ ] Remove "most accurate on the market" copy from homepage draft — Owner: [Marketing] — Due: [date]
```

The comment must carry no work-product or privilege header, no risk rationale, no internal legal discussion, no regulatory citations and no escalation notes. The full analysis stays in the separate privileged memo.